The concurrent upstream request limit of a Claude apps gateway replica, 256 by default, translates into a request rate. A replica fills the limit at about the limit divided by the average number of seconds a request stays open.

```text
rate that fills the limit ≈ limit / average seconds open
256 / 10 ≈ 26 requests a second
```

With requests that stay open for 10 seconds on average, a replica at the default is therefore full at about 26 requests a second. Streaming responses count as open until the stream ends.